**Fetching Claude's final tool-use message in Go**

A Go program that needs only the end result of a tool-using exchange with Claude can run the whole loop in one call. First construct the beta tool runner from your tools and request parameters using `NewToolRunner`, then call `RunToCompletion` with a context and check the returned error. Here `client` comes from `anthropic.NewClient()`, `ctx` is a context, and `getWeather` is an existing tool.

```go
runner := client.Beta.Messages.NewToolRunner(
	[]anthropic.BetaTool{getWeather},
	anthropic.BetaToolRunnerParams{
		BetaMessageNewParams: anthropic.BetaMessageNewParams{
			Model:     anthropic.ModelClaudeOpus5_6,
			MaxTokens: 1024,
			Messages: []anthropic.BetaMessageParam{
				anthropic.NewBetaUserMessage(anthropic.NewBetaTextBlock("What's the weather like in Paris?")),
			},
		},
	},
)
finalMessage, err := runner.RunToCompletion(ctx)
if err != nil {
	log.Fatal(err)
}
```